A developer building an internal admin dashboard has added a single tile labeled "Claude works unattended in Cowork". His reviewer asks which behavior the tile means, since there are two.

The Compliance API endpoint `GET /v1/compliance/organizations/{organization_id}/settings` keeps them apart, and the dashboard needs a tile for each.

`cowork_act_without_asking_mode_enabled` corresponds to the admin setting "Allow 'Skip all approvals' mode". It reports whether members can let Claude act without asking for approval in Cowork. In unified Chat and Cowork, it applies to scheduled tasks and the built-in browser.

`cowork_auto_mode_enabled` corresponds to "Allow Auto mode". It reports whether members can let Claude approve its own actions after a safety check, and it applies to Cowork and to unified Chat and Cowork.

Both Booleans describe what members are allowed to turn on at the organization level. Limits from a member's role are not reflected.